Task budgets run, in beta, on Claude models from five families. The feature gives a model an advisory token budget for a full agentic loop and uses the header `task-budgets-2026-03-13`.

- Opus: claude-opus-4-7, claude-opus-4-8, claude-opus-5, claude-opus-5-5, claude-opus-5-6
- Sonnet: claude-sonnet-5-5, claude-sonnet-5-6
- Haiku: claude-haiku-5-5
- Fable: claude-fable-5, claude-fable-5-1, claude-fable-5-2
- Mythos: claude-mythos-5, claude-mythos-5-1, claude-mythos-5-2, claude-mythos-preview

The Haiku family has a single supported model, while Opus has the most, with five.